**A loaded plugin that makes no measurable difference**

A Claude Code plugin can load correctly in `claude plugin eval` and still score about the same as the no-plugin baseline, leaving `Δ` near zero. If the `tool_used: Skill` grader fails alongside that flat result, treat it as genuine evidence in most cases: the prompt's wording isn't causing the skill to trigger. Keep the suite unchanged and re-run it after the edit. The thing to edit is the skill's `description`. This reading applies only once the plugin has loaded, since a case for which no plugin was found is a separate problem.